**Reporting the CAD document check in a claude-for-manufacturing geometry estimate**

An estimator who typed a feature list by hand (`hand_entered`), or a run that read a STEP file as text, never opened a CAD document, and those are the only cases that a claude-for-manufacturing geometry estimate may mark `not_applicable`. Any other estimate has to report `clean`, `foreign_geometry` or `not_checked` for its check on stray geometry. Every outcome short of `clean` needs an explanation of what turned up or why checking was impossible, written in the string field `detail`. The required four-value enum holding the outcome is `document_integrity.result`.